**Q: Solo developer, about to grow into a small team. What do I need before code can manage our Claude Console setup?**

You need an organization first. An individual Console account can't create an Admin API key, so set up an organization in order to use the Admin API, which manages members, invites, and workspaces.

Once you have a Claude Console organization (`platform.claude.com`), a program can manage it with either of two credentials:

* a Console Admin API key, a stored secret belonging to the organization
* a token with the `org:admin` scope, which is short-lived and acts as a person or a service account

Both reach the whole organization, although a few tasks work with only one of them. Neither an Admin API key nor a token with only that scope can call Claude.